A marketplace or plugin name that Claude Desktop's managed marketplace sync would reject now draws a warning from `claude plugin validate`, and plugin authors may set a `skills` path of `"."`. For people installing plugins, a stale marketplace catalog is refreshed and the attempt retried before `/plugin install` says a plugin was not found, and `/reload-plugins` is no longer always needed, since plugins installed from `/plugin` activate at once when that is safe. Claude Code 2.1.221 introduced all of these.